**Q: Our egress proxy is old and only speaks TLS 1.2. I heard Anthropic's certificates are changing. Do we need to act?**

That depends on whether the proxy supports P-384. The TLS certificates for the Claude API, Claude Console, and claude.ai are changing to P-384 keys. Most clients need no changes, but a client or proxy that uses TLS 1.2 without P-384 should be fixed now.

You have two options: enable TLS 1.3, or enable P-384. TLS 1.3 is the recommended one, and the Claude API will require it in the future, so a proxy limited to TLS 1.2 will eventually need that upgrade anyway. Separately, if you pin Anthropic's certificates anywhere, check your pins.